**Which conversations are holding the containers?**

A hotel-concierge agent's tool call is stuck, and `docker ps` shows 10 sandbox containers on the developer's self-hosted Claude Managed Agents Docker Compose stack. That is one for each of the stack's 10 workers. She wants to know which sessions own them, and has been opening sessions one at a time to guess.

Each sandbox container carries a label with its session's ID. This command, run in the `docker compose` terminal, prints the ID behind every container:

```bash
docker ps --filter label=cma-server.sandbox --format '{{.Label "cma-server.session"}}'
```

Her stuck session won't appear in the output. A session that is waiting for a worker has no container yet, so the list contains only sessions that hold workers. From it, she picks the sessions that she no longer uses and archives them.